### Fields removed from beta user profiles in PHP SDK 1.18.0

`trust_grants`, `external_id` and `external_user_onboarded_at` were removed from beta user profiles in version 1.18.0 of the Anthropic PHP SDK (2026-12-07). The type behind `trust_grants` was removed along with the field. Code written against earlier versions should move to the replacements:

```text
trust_grants               -> programs
external_id                -> external_user_details.reference_id
external_user_onboarded_at -> external_user_details.onboarded_at
```

Two of the three replacements sit inside `external_user_details`.